The "Invalid Base64 characters" test in SEP-2243, the Model Context Protocol proposal for Streamable HTTP headers created on 2026-02-04, uses a value whose prefix and suffix are correct but whose contents include characters that Base64 does not allow:

```
=?base64?SGVs!!!bG8=?=
```

A server MUST respond with HTTP 400 and the `HeaderMismatch` error code, which is `-32001` in the SEP and `-32020` in the current MCP specification. Intermediaries between client and server, such as gateways, MAY reject the same request with a 400 status code.